Net performance has a prominence requirement in the performance advertising checks of the Claude for Financial Advisors SEC compliance checklist, a snapshot of the rules as of July 2026. Wherever gross performance is shown, net performance must appear with at least equal prominence, for the same time period and with the same methodology. A separate check in the same list, one of the Marketing Rule (Rule 206(4)-1) checks, bars any statement or implication that the SEC has approved or reviewed a performance calculation.